Asia-Pacific, Canada, Europe, and the United States are the areas in which Claude Platform customers can pick regions on their cloud provider. The selection covers both the place where data is kept and the place where requests are handled. Anthropic calls this option Residency and groups it with its other controls and safeguards for customer data.